**Confining the Claude Desktop 3P built-in browser to named hosts**

An administrator who wants the built-in browser in Claude Desktop on third-party (3P) to open, load from, and send data to only certain hosts needs two controls. One is a firewall or proxy rule, because Claude Desktop doesn't check some connections opened by a page's scripts, and links, buttons, forms, or scripts on a permitted page can still lead to a blocked or unlisted site.

The other control is in the app's configuration: listing specific hosts in `allowedEgressHosts`. Under the default `allow` site policy, that list becomes the full set of sites that Claude can open, and it also limits what pages load and send.